**Q: If my lesson link is broken, will the differentiation skill just have Claude write a plausible English lesson and carry on from there?**

No. The English language arts (ELA) reference of Anthropic's `k12-lesson-differentiation` skill forbids it in these words: "Do NOT silently fabricate a lesson." When a linked URL fails to fetch or returns unusable content, Claude is told to surface the error clearly and ask you to paste the lesson text or upload the file. A matching rule covers uploads. If the file is unreadable on the first attempt, Claude should state the error clearly and ask you to re-share it.